The three-client maximum on a Claude Enterprise MCP tunnel covers all installs added together. A tunnel client is a pod or a host, and when the total goes above three, one client can be refused. This matters when you add a second install to change the certificate option: on Helm, pick that install's `gateway.replicaCount` so that the sum stays at three or fewer.